# Briefing: The Zoom Plugin's Meeting Lifecycle Examples

**What it is.** The GitHub repository anthropics/knowledge-work-plugins holds a partner-built Claude plugin for Zoom, meant for planning, building and debugging Zoom integrations. Inside its rest-api skill is a "Meeting Lifecycle" example file. The file offers working examples in curl and Node.js for the sequence Create → Update → Start → End → Delete, together with webhook event integration.

**What it requires.** The examples assume a Server-to-Server OAuth token whose scopes (granted permissions) include at least `meeting:write` and `meeting:read`. Requests go to the base URL `https://api.zoom.us/v2`.

**How failures surface.** The Node.js helper functions `createMeeting`, `updateMeeting` and `getMeeting` each call `fetch` and handle errors alike. If `response.ok` is false, the helper parses the JSON response and throws an Error that includes the message from the API. In `createMeeting` the branch reads:

```javascript
  if (!response.ok) {
    const error = await response.json();
    throw new Error(`Failed to create meeting: ${error.message}`);
  }
```

**What a successful create returns.** The sample response identifies the meeting in two ways, by a numeric `id` and by a string `uuid`, and names the host through `host_id`. It describes the meeting with `topic`, `type`, `start_time`, `duration`, `timezone`, `created_at` and `settings`. It also supplies two URLs built on the numeric id: the sample `join_url` is `https://zoom.us/j/93123456789`, and the sample `start_url` is `https://zoom.us/s/93123456789?zak=...`. The usage code logs two of these values from the object that `createMeeting` returns:

```javascript
const meeting = await createMeeting(accessToken, meetingData);
console.log('Meeting created:', meeting.id);
console.log('Join URL:', meeting.join_url);
```